A bike-share operator has an agent that reads repair tickets and closes finished ones through an OAuth-protected MCP server. The developer needs to ask for both read and write permission, and wonders what happens if she asks for nothing.

With workload authorization grants (WAG), the by-request Claude Managed Agents beta on the Claude API that lets an agent authenticate as itself, she uses the optional `scope` field of the `wag` credential. It is one string of OAuth scopes with spaces between them, here using her server's scope names:

```json
{"type": "wag", "mcp_server_url": "https://mcp.example.com/mcp", "scope": "tickets:read tickets:write"}
```

The list is a request: the authorization server decides which scopes it grants. Leaving `scope` out has two possible outcomes, since the authorization server either applies its default scope or refuses the request. The MCP server's documentation says whether to set the field.